A resume on an Anthropic Ruby SDK message thread (beta) is the request that continues a reply that stopped early. It reuses the params and `extra_headers` of the call that stopped, credentials included, for that request only. If you use a tool runner or might resume by hand, set credentials and MCP servers when you create the thread or runner, not per call. Pass per-call values again after any failed call or broken stream, or when you pass a token or disable resumption.